**Initiative in recent Claude models: what happens without being asked**

Recent Claude models make several choices about pace and depth on their own. Each has a benefit, a possible cost, and a control.

The first concerns tool calls. Claude's latest models issue independent calls simultaneously: a research task can produce several speculative searches, and multiple files are read together so that context builds faster. Bash commands can run side by side too, sometimes enough to bottleneck the system. The instruction "Execute operations sequentially with brief pauses between each step to ensure stability." reduces parallel execution.

The second is exploration. Claude Opus 4.6 investigates more up front than previous models, particularly at higher settings of `effort`, the parameter that guides thinking depth. The final result often benefits, yet the model might collect extensive context or pursue multiple research threads nobody requested. Prompts that used to urge thoroughness should be tuned for it.

The third is whether to think at all. Under adaptive thinking, the feature that leaves the amount of reasoning to Claude, complex queries and higher effort levels bring more reasoning, and easier queries may be answered directly. Models differ in how often they skip thinking. Claude Fable 5.2 and Claude Mythos 5.2 think before almost every reply at `high` effort and above.

When thinking is too frequent, which a large or complex system prompt can cause, a prompt may state that thinking adds latency, is typically for problems requiring multistep reasoning, and "When in doubt, respond directly." For some models effort is the better control. Claude Fable 5.2 calls for a lower effort level in place of that prompt, because in Anthropic's testing an answer-directly instruction didn't stop its thinking at `medium` effort and above. Claude Sonnet 5.6 should be tried at `low` effort first, with the prompt tested on that model added for further reduction.